**Gift sent to one address, Claude account on another**

People sometimes receive a gift at an email address that differs from the one they use to log in to Claude. The mismatch is not an obstacle: sign in on the web with whichever Claude account should get the plan and confirm there. The receiving address places no restriction on which account redeems a Claude gift subscription.